Teams whose code is built on Amazon Bedrock's Converse or InvokeModel API can add Claude Haiku 4.5 without leaving those APIs. The one thing to get right is the identifier, since this route expects a Bedrock-style model ID:

```
global.anthropic.claude-haiku-4-5-20251001-v1:0
```

Both APIs belong to the Bedrock endpoint named `bedrock-runtime`, and that endpoint is among the platforms on which Claude Haiku 4.5, the legacy Haiku model released October 15, 2025, is offered.